**Updating a tool's output after it runs, in the Python Agent SDK**

To supply updated output for a tool that has executed, a `PostToolUse` hook callback in `claude-agent-sdk` should return `updatedToolOutput`, because that field covers every tool. A similar field, `updatedMCPToolOutput`, is limited to MCP tools and is not the recommended option. An `additionalContext` string can be returned as well. All three optional keys belong to `PostToolUseHookSpecificOutput`.

```python
async def after_tool(input_data, tool_use_id, context):
    output = input_data["tool_response"]  # adjust as needed
    return {
        "hookSpecificOutput": {
            "hookEventName": "PostToolUse",
            "updatedToolOutput": output,
        }
    }
```